**Our request settings live in a dict. Will my search find them?**

*We build options in a dictionary and pass them along later. For `anthropic` Python SDK 1.x I was going to search for `temperature=`, `top_p=` and `top_k=`. Enough?*

That pattern would miss your dictionary. The sampling parameters removed in 1.x can appear as keyword arguments such as `top_p=` and as quoted dict keys such as `"top_p"`, and the search has to catch both forms:

```python
options = {"top_p": 0.9}   # counts if it feeds an Anthropic SDK call
temperature = 21.5         # thermostat setting: unrelated, leave it
```

Searching for the bare name, as in `rg -n -F 'top_p'`, matches either spelling. The wider search brings in false matches too, so trace each value: only those that reach an Anthropic SDK call need an edit.